An agency consultant named Ingrid looks after several online stores. Before recommending a Claude add-on to a client, she wants an inventory of what comes with it and which outside address it talks to.

For WooCommerce Customer Support by Chatway, a plugin in the Claude marketplace, the contents are one connector and six skills. The connector is named Chatway and connects to `mcp.chatway.app`. Each skill handles one support task:

- `chatway-ai-reply-assistant` drafts and sends customer replies.
- `chatway-connect-channels` links messaging channels and email to a Chatway inbox.
- `chatway-customer-context` reviews a customer's history.
- `chatway-real-time-events` subscribes to Chatway MCP Events and handles the callbacks.
- `chatway-smart-routing` sends conversations needing a person to the right agents.
- `chatway-support-insights` analyzes conversations for recurring issues and trends.

Ingrid can match these six against what her client's support team does each day.